Why do replies keep arriving in fragments? A developer at an event-ticketing company asks this about the agent that drafts venue contracts. He wants each reply from the model in one piece and can't find a switch for it on the provider that the server currently uses.

The rule in self-hosted Claude Managed Agents is that model replies stream unless two conditions hold together: the server uses the `gateway` provider, and that provider's `streaming` setting, `inference.gateway.streaming`, is off. On any other provider, replies stream.

To turn streaming off, he first raises the read timeouts of the model gateway and its proxies to match `limits.model_call_timeout` (20 minutes by default). He removes settings that `gateway` doesn't accept, such as `inference.model_fallback`, because they'd keep the server from starting. Then he switches to `gateway`, sets `inference.gateway.streaming` to `false`, and applies the change. The `bedrock-invoke` and `vertex-raw-predict` formats have the setting off by default.